Midpage Legal Research supports research into US law at both the federal and the state level. The plugin, listed in the Claude marketplace, can also be used to identify governing standards. It connects Claude to case law, statutes, regulations and agency guidance, and users must have a Midpage account to work with it.